**Q: Could you give me a checklist for getting Terraform working with Claude Platform on AWS? I'd rather not discover the prerequisites one failure at a time.**

Three things need to be in place.

1. A workspace. Create the first one in the AWS Console, then note its ID and its AWS region.
2. AWS credentials that belong to your account and hold the permissions in the platform's IAM policies.
3. An Anthropic Terraform provider block with all four of these arguments, since each is required:

```hcl
provider "anthropic" {
  platform       = "aws"
  aws_region     = "us-west-2"
  aws_account_id = "123456789012"
  workspace_id   = "wrkspc_01AbCdEf23GhIj"
}
```

Keep `platform = "aws"` exactly as written. The other three values are examples: substitute your workspace's region, your AWS account ID and your workspace ID. The provider stops if the credentials come from an account other than `aws_account_id`.